To point Claude Code's OpenTelemetry data at a collector listening on `http://localhost:4317` over gRPC, with telemetry enabled and `otlp` chosen as the exporter, set the destination in the shell before launching Claude Code. The address goes in `OTEL_EXPORTER_OTLP_ENDPOINT` and the value `grpc` goes in `OTEL_EXPORTER_OTLP_PROTOCOL`. When the collector requires authentication, such as a bearer token, add it through `OTEL_EXPORTER_OTLP_HEADERS`.

```bash
export OTEL_EXPORTER_OTLP_ENDPOINT=http://localhost:4317
export OTEL_EXPORTER_OTLP_PROTOCOL=grpc
# Only if authentication is required
export OTEL_EXPORTER_OTLP_HEADERS="Authorization=Bearer your-token"
claude
```